**Later on, can I go back to the Claude Console and download the S3 setup file for Enterprise Frontier Safeguards again? I'd rather not keep a local copy.**

Keep the local copy. Enterprise Frontier Safeguards (EFS, in beta) can store a workspace's Sealed Safety Data in an Amazon S3 bucket you own, which is called customer-owned storage. The file that builds those AWS resources, together with the commands that run it, appears on the **Create in AWS** step of the **Connect storage** dialog. To reach it, open the dialog, enter your bucket's details, and stop at that step. Once **Test setup** passes, the Claude Console no longer displays the file or the commands, so save both before you run the test.